Lena, a front-end developer joining a finance team's fork of the email agent demo (`anthropics/claude-agent-sdk-demos`), started writing fetch calls inside her dashboard view to pull expenses and category totals one by one. She also typed everything as `any`.

The email agent's UI State and Components Specification hands the data to the view as props. A component is typed as `React.FC<ComponentProps<StateType>>` and receives two props: `state`, which holds the entire UI state (the persisted data it is bound to), and `onAction`. The state type is imported from the UI state file:

```typescript
import React from 'react';
import { FinancialDashboardState } from '../ui-states/financial-dashboard';

export const Component: React.FC<ComponentProps<FinancialDashboardState>> = ({
  state,
  onAction
}) => {
  const { expenses, categories, monthlyTotals } = state;
  // render
};
```

Because `state` is the whole object, Lena destructures the parts she needs from it, with TypeScript checking the field names.